While reading a paper, a microbiologist notes an accession number and wants the original reads so that he can reanalyze them. His labmate has a different puzzle: a screen turned up a gene she barely knows, and she wants a broad view of what it is linked to.

Claude Science, Anthropic's research app, has a pre-built Python skill for each, usable once enabled. The `ena-database` skill retrieves raw sequence data by accession from the European Nucleotide Archive, including FASTQ reads, assemblies, and sample metadata. That serves the microbiologist. For his labmate, `harmonizome-database` uses Harmonizome to ask what a gene is associated with across 170+ functional genomics resources at once. In both cases the scientist states the request in plain language and Claude writes and executes the query.